Aisha has approval to try automated pull request review and fixes, but her developers are skeptical and she has no idea what it will cost. She needs an order of steps that starts small.

Anthropic recommends rolling out Claude Ship one agent at a time, starting on one repo. Code Review, the agent that looks for bugs, comes first:

1. Connect a GitHub repo.
2. Set a monthly spend limit.
3. Look at the average cost per review.
4. Add more repos.

PR Steward, the beta agent that works on feedback and failing checks, comes second. Anthropic suggests starting it in Manual mode, where a developer comments to start it. Once the team trusts it, Aisha can have it turned on by default. The early cost figure answers her budget question, and Manual mode leaves her developers in charge of when it runs.